**Q: What characters are allowed in a Claude username? I wanted something like Maya_Builds.**

That one won't fit the format. A Claude username, your unique public @name (in beta on Ultra plans), can include lowercase letters, numbers, and single hyphens, so capitals and underscores are out. The other format rules are these:

- It must be 2 to 30 characters long.
- It needs at least two letters.
- It must start and end with a letter or number.
- It can't have more than six digits in a row.

By these rules, `maya-builds` has a valid format. `maya--builds` fails because of the double hyphen, `-maya` fails because it starts with a hyphen, and `maya1234567` fails with seven consecutive digits. A valid format doesn't guarantee that the name is available.